Under `server-side-fallback-2026-07-01`, the Claude API resolves `output_config.effort`, `output_config.task_budget`, `thinking` and `speed` for a fallback attempt in three steps:

1. A value on the `fallbacks` entry wins.
2. Otherwise the request's value applies, provided the fallback model supports it.
3. Failing that, the fallback model's default applies, and no error is raised.

An invalid value on a supported field is still a 400 error, for example `speed: "fast"` on an entry whose model has no fast mode. Of the resolved values, the response reports only `usage.speed`.